# Worked Example: Exposing a Native C++ Class to C#

Pattern 1, Basic Wrapper Structure, is the first C++/CLI pattern in the Zoom plugin's UI Integration Guide for Zoom Video SDK Windows (Anthropic's knowledge-work-plugins repository). The guide offers its patterns for any native C++ library, and the example uses generic names such as `NativeClass`.

The header declares a `public ref class`, a managed class visible to C#, that keeps a raw pointer to the native object. `NativeClass` is only forward-declared here.

```cpp
// MyWrapper.h (excerpt)
class NativeClass;

public ref class ManagedWrapper {
private:
    NativeClass* m_pNative;
    bool m_disposed;
public:
    ManagedWrapper();
    ~ManagedWrapper();
    !ManagedWrapper();
    bool Initialize();
    void DoSomething(String^ param);
    String^ GetResult();
};
```

The native header, `native_sdk.h`, is included in `MyWrapper.cpp` alone. That file also handles cleanup. The destructor `~ManagedWrapper()` corresponds to `IDisposable.Dispose`, and the finalizer `!ManagedWrapper()` serves as its fallback. The destructor calls the finalizer and marks the object disposed, while the finalizer deletes the native object if the pointer is set and then nulls it.

```cpp
ManagedWrapper::~ManagedWrapper() {
    this->!ManagedWrapper();
    m_disposed = true;
}

ManagedWrapper::!ManagedWrapper() {
    if (m_pNative) {
        delete m_pNative;
        m_pNative = nullptr;
    }
}
```

Strings cross the boundary both ways, and the header includes `<msclr\marshal_cppstd.h>` for string conversion. `DoSomething` turns a managed `String^` into a `std::wstring`. `GetResult` turns a `const wchar_t*` into a managed string and yields `nullptr` when the native result is null.

```cpp
// in DoSomething
std::wstring nativeParam = msclr::interop::marshal_as<std::wstring>(param);
m_pNative->doSomething(nativeParam.c_str());

// in GetResult
const wchar_t* result = m_pNative->getResult();
return result ? gcnew String(result) : nullptr;
```